**Putting a participant's video into a window with the Canvas API**

Showing someone's video in a Windows application built on the Zoom Video SDK takes a window handle and that user's video canvas. The Zoom plugin's `video-sdk/windows` skill stores the handle as `HWND videoWindow_` and fetches the canvas from the user object with `GetVideoCanvas()`. Its example passes `ZoomVideoSDKVideoAspect_PanAndScan` for aspect and `ZoomVideoSDKResolution_Auto` for resolution, then keeps the returned `ZoomVideoSDKErrors` code.

```cpp
IZoomVideoSDKCanvas* canvas = user->GetVideoCanvas();
ZoomVideoSDKErrors ret = canvas->subscribeWithView(videoWindow_,
    ZoomVideoSDKVideoAspect_PanAndScan, ZoomVideoSDKResolution_Auto);
```

The Canvas API method that joins the canvas to the window is `subscribeWithView`.